A small JSON object with a repeated user ID and the type `user_deleted` is what the Claude API sends back once a member has been removed from the organization:

```json
{
  "id": "user_01WxYzAbCdEfGhJkMnPqRsTu",
  "type": "user_deleted",
  "user_id": "user_01WxYzAbCdEfGhJkMnPqRsTu"
}
```

The ID shows up under `user_id` and again under the deprecated `id`. This body is an example 200 response from the Remove User endpoint.